**The Linked billing spend cap is not a hard ceiling**

The spend cap of Linked billing, in beta on Claude Platform, limits an app's monthly billing to a customer, yet the final total can land above it. Claude Platform still serves the request that crosses the cap, and requests that are already running finish. How far the total goes over depends on concurrency: the excess is larger when many requests run at once.